Two companies share work on a fleet maintenance agent, and a setup script from the partner firm still carries the partner's API key. When the script tries to work with stored credentials, it receives status 403 and a message starting:

```
The organization that sent this request is not allowed from this sandbox.
```

The script runs in a `limited` cloud sandbox on Claude Managed Agents, a beta that uses the header `managed-agents-2026-04-01`. The Claude API returns this message for vault or vault credential requests that fail because another organization owns the key. The key can be valid and still be refused from this sandbox.

The vault request should be moved out of the sandbox. Because the Claude API generates the error, adding hostnames to `allowed_hosts` changes nothing. Changing networking to `unrestricted` is also to be avoided, because anything in the sandbox could then leave it.